**From notebook to schedule**

The notebook for the Claude Cookbook's scheduled repository reviewer runs the first two review cycles by hand. Putting that read-only Claude Agent SDK (Python) reviewer on a recurring schedule does not require extracting the runner from notebook cells, because the same runner is already packaged as a script next to the notebook. You run the scheduler yourself, for example cron, and deploy the companion file, which is named `scheduled_review.py`.